**Keeping agent and environment definitions under version control**

Claude Managed Agents agents and environments can be created from SDK code, for example in Ruby, but that route is intended for cases where they must be provisioned programmatically. The recommended route treats them as files that live in version control next to the rest of a project. Those files are then synced from the command line, and the application keeps only the stored agent ID for its sessions. The CLI command that performs the sync is `ant apply`.